Priya is building a log-inspection agent on the Claude API. Her agent opens server log files, and some of them run to megabytes. She has been trimming each file by hand before a run so that a single view does not flood the conversation.

The text editor tool has a setting for this. In the beta Messages endpoint (`POST /v1/messages`), the version `text_editor_20250728`, named `str_replace_based_edit_tool`, accepts an optional number called `max_characters`. It sets the maximum number of characters displayed when viewing a file, and its minimum value is 1.

```json
{
  "type": "text_editor_20250728",
  "name": "str_replace_based_edit_tool",
  "max_characters": 10000
}
```

If Priya leaves `max_characters` out, the default applies and the full file is displayed. With the definition above, a view shows at most 10,000 characters.